**List cost versus contracted price**

List cost is not the price in your contract. In Claude Managed Agents (beta), it is a session's consumption valued at public list rates, and it is the measure that a session budget enforces. Negotiated discounts do not slow it down: the session reaches its cap when the list-price total reaches it. For an organization with such discounts, the amount actually billed might come in lower than the cap.